Shield uses the Claude Compliance API to capture Claude Enterprise chats, files, projects, and artifacts into compliant long-term storage. The stored content is surveilled with behavioral analytics and risk detection based on NLP (natural language processing). Regulated financial institutions get an examination-ready recordkeeping and eDiscovery layer for their Claude usage from this integration.